While proofreading a sales follow-up skill for Anthropic's small-business plugin, a technical editor finds a line that calls one customer database the main choice and another the one to use if the first is missing. He wonders whether the wording is harmless.

The plugin's connector-neutrality rule, in `shared/connector-neutrality.md`, forbids it. Its core statement is "Connectors in the same category are peers." A connector is a link to an outside tool, and a category is a kind of tool: "A ledger is a ledger. A CRM is a CRM. A mailbox is a mailbox." No skill may name one connector as the default, the primary, the one that takes precedence, the fallback vendor, the alternate or the lesser path. The instruction to skill authors is "Name what is connected, and run on that." The editor rewrites the line so that it refers to the CRM the owner has connected.